When a user is looking at a chart rendered inline in chat, Claude should still have something to reason from. For that purpose, the MCP tool that feeds the chart should send back a written summary next to the data that the widget draws. This is the guidance for display-only widgets in the widget-templates reference of `build-mcp-app`, a skill in the mcp-server-dev plugin of anthropics/claude-plugins-official. Its `show_chart` example returns a sentence about how much revenue changed over the range, followed by the points:

```typescript
return {
  content: [{
    type: "text",
    text: `Revenue is up ${data.change}% over the ${range}. Chart rendered.\n\n` +
          JSON.stringify(data.points),
  }],
};
```